The Claude Tag API and the Anthropic Terraform provider treat a missing setting in opposite ways. A direct request to the API (beta, Claude Enterprise organizations only) doesn't touch a setting that it omits. A Terraform apply on a channel or workspace resource clears an omitted `enabled`, `instructions`, `model`, `environment_id`, or `guest_policy`, and the stored value is lost permanently. A channel's reply mode, `reply_mode`, isn't among the cleared settings: it stays as it was when the configuration doesn't mention it.